# Annotated Request: A New Screenshot Against a Fixed Style Guide

A design team checks interface screenshots against a long style guide using `claude-opus-5-6` through the Claude API's Python SDK. The guide is identical on every call, while the screenshot is different each time. The request below combines image input with prompt caching, the feature that cuts the cost of large repeated context.

```python
import base64
import anthropic

client = anthropic.Anthropic()
STYLE_GUIDE = "Full text of the style guide..."

with open("screenshot.png", "rb") as f:
    image_data = base64.standard_b64encode(f.read()).decode("utf-8")

response = client.messages.create(
    model="claude-opus-5-6",
    max_tokens=16000,
    system=[{
        "type": "text",
        "text": STYLE_GUIDE,
        "cache_control": {"type": "ephemeral"},
    }],
    messages=[{
        "role": "user",
        "content": [
            {"type": "image",
             "source": {"type": "base64", "media_type": "image/png",
                        "data": image_data}},
            {"type": "text", "text": "Which rules does this screen break?"},
        ],
    }],
)
```

**The `system` list.** To mark the guide itself for caching, `system` is written as a list of text blocks, and the block holds its own `cache_control`. This is manual cache control, used here because the team wants to name the exact block.

**The constant.** `STYLE_GUIDE` contains no timestamp or per-request identifier. Caching works by prefix match, so one altered byte in the prefix invalidates whatever follows it. The material that varies stays in `messages`, outside the frozen system prompt.

**The `content` list.** A user turn with a picture holds an image block and a text block. The order shown, image and then question, follows Anthropic's examples.

**The `source`.** With `"type": "base64"`, the picture travels inside the request: `media_type` declares the format as PNG, and `data` carries the encoded string produced from the file's bytes.